The regression set is what the commerce-evals skill (commerce-builder Claude Code plugin, anthropics/commerce-agents) says to run on every merge. The merges that trigger it are those touching the agent itself, a skill, a tool description, or a fixture. Each eval case in the set is run over several trials rather than once, and the outcome is decided by a pass threshold that is set per set.